A museum audio-guide startup uses a compact, roughly 700-token instruction set for answering visitor questions. The founder wonders whether something that small can get cheaper repeat processing on Claude Sonnet 5.6.

It can, through Claude API prompt caching, which reuses a prompt prefix marked with `cache_control` once the prefix reaches the model's minimum length. That minimum is 512 tokens on these models:

- Claude Opus 5.6, Opus 5.5 and Opus 5
- Claude Fable 5, Fable 5.1 and Fable 5.2
- Claude Mythos 5, Mythos 5.1 and Mythos 5.2
- Claude Sonnet 5.6 and Sonnet 5.5
- Claude Haiku 5.5

At 700 tokens, the guide's prefix clears the threshold, while a 400-token one would silently go uncached. Since the startup's cost plan would depend on the figure, it should confirm these values in Anthropic's prompt caching docs before relying on them.